The owner of a small print shop asks Claude to hook up his inventory tool and expects it to start coding right away. The build-connector skill in Anthropic's Small Business plugin has Claude look before it builds, since an hour spent building something that already existed is an hour the owner paid for nothing. The search follows a fixed order: first the Claude connector directory and MCP registry, then Zapier, then scheduled exports. Claude reports what it found and only then builds. When a build is needed, it is the Zapier connection, never hand-written API code. The skill marks starting a Zapier connection immediately as a mistake, and it calls writing custom code against the tool's REST API the worse one.